**Q: I'm matching Claude Tag sessions from the Compliance API back to our Slack setup. What exactly goes in `slack.workspace_id`?**

In the response of List remote sessions (`GET /v1/compliance/apps/sessions/remote`), the `slack` object describes a Claude Tag session's Slack conversation, and `workspace_id` says where in Slack that conversation is recorded. Usually it is Slack's own identifier for the workspace, which looks like `T0123ABCD`. When the conversation is recorded under a Slack Enterprise Grid instead of under one of the Grid's workspaces, the field carries the Grid's identifier, such as `E0123ABCD`. If neither a workspace nor a Grid is recorded, the value is null, so your code has to accept that. Be careful with the first letter too: some older workspace identifiers also start with `E`.